A Claude API refusal is the response to a refused request, and Anthropic characterizes it in three ways. It has a set of fields. It has documented timing, meaning when it arrives. It also has a refusal category, a classification with several possible values, each of which covers a defined scope. Fields and timing are described under refusal responses, while the values are described under refusal categories.